**Why a prompt has not reached the collector yet**

While testing a new custom OpenTelemetry collector for her Claude Enterprise organization, a site reliability engineer gives Claude for PowerPoint a long task. Model-call spans arrive, but the prompt she typed is nowhere, and she suspects a dropped record.

The prompt travels on `agent.query`, the root span of the turn in the Claude for M365 audit trail. It has SpanKind `INTERNAL`, there is one per user turn, and it is sent only when the turn ends: when Claude finishes, the user presses Stop, an error ends the turn, or the user starts a new chat. She should look again once the task is done.

If the task pane closes or reloads first, delivery is best effort. Some Office apps close the pane without notifying the add-in, and nothing is sent then.